**I'm writing shared middleware that retries refused customer requests on the developer's own account. Does that fallback work for every organization?**

No. In Claude Platform OAuth linked billing (beta), the usual way to serve a refused customer at your own cost is to resend the request as your operator service account with `bill_to: "self"` in `billing_policy`. An organization that Anthropic has limited to billing customers can't pay for requests itself, so the fallback fails there.

Such an organization sees 403 `linked_billing_required` on a request that bills no customer. The right response is to send the request as one that the customer pays for, using `bill_to: "user_profile"` in `billing_policy` or the customer's access token. Have your middleware skip the self-pay retry for those organizations.